**The context window in Claude Code**

The context window is the maximum amount of text the model can consider at once. Claude Code displays a live indicator showing how full it is during a session. Once the window fills up, Claude can no longer see the oldest parts of the conversation clearly, and quality drops. Two commands keep it under control: `/clear` wipes the chat history, and `/compact` condenses it into a short recap.